**Should my `reasoning` column be required?**

*We save streamed Claude Messages API replies to a database. Every request uses adaptive thinking, so I marked the reasoning field mandatory. Some inserts now fail.*

Make the field optional. With adaptive thinking (`"type": "adaptive"` in the `thinking` parameter), Claude determines for itself whether to think on a given request, so a stream can finish without ever opening a `thinking` content block. Those replies are valid and belong in your table with the reasoning left empty.

The ordering is dependable. When a thinking block is present, it streams before the text block. Check the block type on each `content_block_start` event, and write to the reasoning field only if a block of type `thinking` appears.